Clicking **Test sign-in** on a connector's row opens the claude.ai test page as the account you use in the Claude Console. The alternative is **Copy test link** in the row's menu, which gives you a link to open as another account. Both are under **Connectors** on the OAuth app's **Settings** tab. Either one leads to the page where you test sign-up from your connector, the Signing in with Claude beta feature that offers **Continue with Claude**, so the tester needn't be the Console account.